**Isolating a step that generates large intermediates**

Picture a Claude workflow in which a single stage stands on its own yet produces a great deal of working material. The question to ask is whether the model making the final decision must see that material to decide properly. When it must, leave the stage where it is. Otherwise hand the stage to a subagent, and consider a less expensive model for it.